The task budget countdown in the Claude API (task budgets are in beta) is visible only to the model. Responses have no remaining-budget field, the `usage` object holds no `task_budget` information, and the SDK offers no accessor for it. A client that wants to track spend can sum token usage across the requests in its loop. When carrying a budget across compaction, it can pass its own figure forward in the `remaining` field of `task_budget`.